Summarizing and creating several pages and work items at once is one way Claude can help scale a user's work, according to Anthropic's announcement of May 1, 2025. Claude can also collaborate on building new products and managing tasks. The pages are Confluence pages and the work items are Jira work items, and Claude reaches both Atlassian products through Integrations, Anthropic's feature for connecting apps and tools to Claude.